**Q: Since the advisor model runs on Anthropic's side, I figured its advice gets saved there and I can fetch it later. How do I look it up?**

There is no stored copy to look up. With the advisor tool (beta) on Claude's Messages API, the advisor model's output is returned in the API response, and nothing is stored server-side after the response.

You are right that Anthropic runs the advisor server-side. The executor model, which handles your task, emits a `server_tool_use` block. The advisor then reads the transcript and returns its guidance in an `advisor_tool_result` block, and the executor continues with that advice before the response goes back to your application. The response is where the advisor's output reaches you.